**Opening a server's link the right way**

To save taps, Hana's mobile app, a Model Context Protocol (MCP) client, opens server-supplied links instantly in a panel with no address bar, where her code can read the fields users type into.

The links are URL mode elicitation requests (`elicitation/create` with `mode: "url"`), which move an interaction out of the client and into the browser. MCP proposal SEP-1036 (created 2025-07-22, status Final) places four requirements on clients: use secure browser contexts that prevent inspection of user inputs, validate URLs for protection against Server-Side Request Forgery (SSRF), obtain explicit user consent before opening URLs, and clearly display target domains. Hana's app should validate the URL, show the domain, wait for the user's consent, and open the page where her code cannot inspect input.

The current MCP specification, not this historical proposal, is authoritative.